**Permission to call Claude on Google Cloud**

A project with the Agent Platform API on and a Claude model enabled does not by itself let you call Claude. On the Google managed service, your own account still needs permission, and so does every other user's. The identity making the calls must hold an IAM (Identity and Access Management) role with `aiplatform.endpoints.predict` in it. An example is `roles/aiplatform.user`, whose name is Agent Platform User.